The top-level effort setting on the Claude Messages API does more than choose an effort level: it also shapes the rendered prompt. This is why it interacts with prompt caching. When the value changes in the middle of a conversation, the prompt can be rendered differently, and all or part of the cache can be invalidated. The breakage is silent and shows up as higher cost, so cache health deserves another check whenever this setting is changed.